**Q: Security software on our servers blocks access to `~/.aws`. Does that matter for Claude Desktop SSH sessions on Bedrock?**

It does, if the software keeps Claude Code out. During a Claude Desktop SSH remote session on Amazon Bedrock that signs in with the host's AWS profile, Claude Code runs as the connecting user on the host, and it has to be able to read the AWS `config` and `credentials` files.

Take this to your security team and agree on one of two fixes: an exception that lets Claude Code read `~/.aws`, or another folder for the AWS files, which you name with `inferenceBedrockAwsDir`. Signing in with a host profile requires Claude Desktop 7.37095.0 or later and a Linux or macOS host.